Keeping digitized postal mail in order and seeing where things stand are both possible from within Claude. Folders and tags serve to organize the mail. A user can also look over the status of the mailbox and its alerts, or see how far a mail-handling request has progressed. The Claude Marketplace listing that offers this to LegalZoom Virtual Mail account holders is LZ Virtual Mail.